**Citing the right standard for oral and print-based K–2 lessons**

A decode-words standard has no place on a lesson limited to "oral identification only". Lessons where children hear and blend sounds without print belong under phonological awareness, a standard family exemplified by RF.2, while lessons where children decode or spell belong under phonics, RF.3. The principle is that the standard named on a plan must reflect the skill actually taught. Claude receives this instruction from `references/ela.md`, the ELA pedagogy file of the Claude for Teachers skill `k12-lesson-plan-creation`.